# Reference table: Claude for Work at GitLab, team by team

According to Anthropic's case study on GitLab's use of the Claude Enterprise plan, GitLab team members reported four broad uses of Claude for Work: writing, brainstorming, research and problem-solving. Those general uses supported more specific workflows in each department.

| Workflow | Who | What they did with Claude |
|---|---|---|
| RFP (request for proposal) responses | Sales team | Quickly generated and customized responses, saving significant time on repetitive tasks |
| Content creation and translation | Marketing team | Generated and translated content efficiently |
| Documentation | Technical writers | Rewrote and improved documentation for consistency and clarity |
| Internal tool development | Developers | Created small applications and scripts, which introduced new automation into their workflows |
| Data analysis | Teams | Uploaded reports, asked questions and gained insights from the data |

The first two rows match an outcome of GitLab's initial pilot program, where the case study records significant time savings in RFP responses and content generation. The same pilot also brought improved collaboration and skill sharing across teams, and it left team members more likely to take on complex tasks.

Taylor McCaslin, product lead for AI and ML tech at GitLab, summarized the breadth of use this way: "We are finding endless use cases for Claude. It's the most utilized new tool I've seen."